A language-practice app loads its prompt and tool list from a live config service, so any edit reaches learners on their very next message. The developer is about to push a trimmed set of instructions and a narrower dictionary tool to reduce the delay before Claude replies.

The rollout needs a different trigger. Input-token reductions on the Claude API, whether trimming the prompt, deferring with tool search or skills, or narrowing what a tool returns, edit `system` or `tools`. They should be made between conversations. A change to the tools, or an edit to anything already sent, can restart the prompt cache for a conversation in progress.

The developer can pin each lesson to the `system` and `tools` it began with and apply the new config only to new lessons. When a running conversation needs new instructions, a mid-conversation system message is the append-only alternative to rewriting `system`.